A computer toolset subclass doesn't have to implement every action. The computer toolset is the beta class for computer use in Anthropic's Python SDK (version 1.12.0 or later) and TypeScript SDK, and a developer writes methods only for the actions the task needs. For exporting a PDF from a desktop app, `screenshot`, `left_click` and `type` can be enough. Any action left unimplemented is sent to the API as disabled.